**How to Run a Bundled Script from a Claude Code Plugin Command**

A command shipped inside a Claude Code plugin often needs the plugin's own files. The plugin-dev command-development reference (`anthropics/claude-plugins-official`) solves this with `${CLAUDE_PLUGIN_ROOT}`, a special environment variable available in plugin commands that resolves to the plugin directory's absolute path. It keeps paths portable across different installations, and the reference calls it essential for multi-file plugin operations.

1. **Permit the tool.** In the YAML frontmatter at the top of the command file, set `allowed-tools: Bash(node:*)` for a Node script.

2. **Call the script through the variable.** Bash execution uses an exclamation mark followed by a backtick-quoted command, and `$1` is the first positional argument. End with an instruction for handling the output:

```markdown
---
description: Run custom linter from plugin
allowed-tools: Bash(node:*)
---

Lint results: !`node ${CLAUDE_PLUGIN_ROOT}/bin/lint.js $1`

Review the linting output and suggest fixes.
```

3. **Know what the variable becomes.** It expands in bash execution and in `@` file references alike. These two lines:

```markdown
Run analysis: !`node ${CLAUDE_PLUGIN_ROOT}/scripts/analyze.js`

Read template: @${CLAUDE_PLUGIN_ROOT}/templates/report.md
```

expand to:

```
Run analysis: !`node /path/to/plugins/plugin-name/scripts/analyze.js`

Read template: @/path/to/plugins/plugin-name/templates/report.md
```

4. **Avoid relative paths to plugin files.** The reference says to always use the variable for plugin-internal paths. `@./templates/foo.md` resolves against the current directory and not the plugin, so the correct form is `@${CLAUDE_PLUGIN_ROOT}/templates/foo.md`.